**Which CREparser Lease Abstraction feature fits the question?**

Besides summarizing leases, the CREparser Lease Abstraction connector for Claude answers two narrower questions. The choice between them depends on the documents in hand.

**Does the signed lease match what was set out earlier?** Use the LOI check when there is a letter of intent (LOI) or a term sheet as well as the signed lease. CREparser compares the one with the other. Its marketplace listing says that every deviating term is flagged. It also says that a right or obligation is flagged when the lease adds it and the LOI never mentioned it, so the check covers additions as well as changes.

**Which landlords have to agree to a transaction?** Use a consent sweep when there is a portfolio of leases and an asset sale, merger or change of control is in view. The sweep identifies the leases that need the landlord's consent and supplies the clauses that decide the point.

**Which tool names are relevant to the documents?** The connector lists 19 tools in all. Those whose names concern getting files in are `lease_prepare_upload`, `lease_open_upload` and `lease_combine_pdfs`. Reading and searching appear in `lease_read_pdf`, `lease_read_pages` and `lease_search_text`. The list also has `lease_refresh_pdf_access` and `lease_delete`.

**Which names concern keeping or exporting work?** Reviews appear in `lease_save_review` and `lease_load_review`, templates in `lease_save_template`, and export in `lease_export`. One further tool is named `lease_account`.